**How to go from an empty terminal to a first Claude API response with the `ant` CLI**

These steps set up `ant`, the command-line tool for the Claude API, on macOS, Linux or Windows Subsystem for Linux (WSL).

1. Install the binary. The curl installer works on all three systems:

```bash
curl -fsSL https://platform.claude.com/install/ant.sh | sh
```

On macOS, Homebrew is an alternative:

```bash
brew install anthropics/tap/ant
```

2. Confirm that the shell can run it:

```bash
ant --version
```

3. Sign in. The following command opens an OAuth flow in your browser against the Claude Console. The credentials that result are saved on your machine, and the CLI uses them for its API calls.

```bash
ant auth login
```

Anyone who signs in from inside WSL should run their own code inside WSL as well, so that the code finds the sign-in.

4. Send a message to the Messages API:

```bash
ant messages create \
  --model claude-opus-5-6 \
  --max-tokens 1024 \
  --message '{role: user, content: "Hello, Claude"}'
```

5. Read the output. What comes back is the complete API object rather than only the reply text. It contains `model`, `id`, `type`, `role`, `content`, `stop_reason` and `usage`. The reply sits in `content` as a block whose `type` is `text`, and `usage` reports `input_tokens` and `output_tokens`.